**Claude Tag opened a draft PR for a bug one of our teammates reported, and it looks done. Is there anything I should check, or can I just merge?**

Do two checks before anyone merges. First, read the changed code in the pull request itself. Second, look at the new test and confirm that it covers the case described in the bug report. Claude Tag, which reproduces reported bugs from a channel thread and proposes fixes, opens the pull request under its own GitHub account, so your branch protection and review rules apply as well. The decision to merge belongs to an engineer. If either check turns up a problem, reply in the thread and Claude updates the same pull request.